Webhook timeouts on a Zoom Team Chat chatbot are caused by a slow response, according to the Zoom plugin's Team Chat webhook guide (anthropics/knowledge-work-plugins), which says Zoom expects a 200 response within 3 seconds. The guide's fix is to return a 200 status immediately and process the event asynchronously:

```javascript
app.post('/webhook', (req, res) => {
  verifyZoomWebhookSignature(req);
  
  // Respond immediately
  res.status(200).json({ success: true });
  
  // Process asynchronously
  processWebhookAsync(req.body);
});
```